**Custom connectors and unverified services**

Custom connectors connect Claude to arbitrary services that Anthropic has not verified, by way of remote MCP (Model Context Protocol) servers. Connecting one grants Claude the ability to access data in that service and potentially modify it, based on your permissions. Connect only to remote MCP servers that you trust, and stay aware of Claude's interactions with web connectors.